`AnthropicBedrock` is the Anthropic TypeScript SDK client for calling Claude with the `InvokeModel` API on Amazon Bedrock's `bedrock-runtime` endpoint. It has a sibling, `AnthropicBedrockMantle`, which belongs with the `bedrock-mantle` endpoint instead. One installation delivers both classes:

```bash
npm install @anthropic-ai/bedrock-sdk
```

The shorter name can look like a general default for Bedrock, but it is tied to the `bedrock-runtime` path. An application that targets `bedrock-mantle` should pick the client whose name ends in `Mantle`.